**I break on any idle status, and my Rust program quits in the middle of a Claude Managed Agents task. Isn't idle the same as finished?**

Idle doesn't always mean finished. In Managed Agents (beta), check `idle.stop_reason.kind()` on each `SessionStatusIdle` event. When it is `"requires_action"`, stay in the loop and keep reading. For any other stop reason, break. `SessionStatusTerminated` always ends the loop:

```rust
use anthropic::types::beta::sessions::events::BetaManagedAgentsStreamSessionEvents as Event;

while let Some(event) = stream.try_next().await? {
    match event {
        Event::SessionStatusIdle(idle) => {
            if idle.stop_reason.kind() != "requires_action" {
                break;
            }
        }
        Event::SessionStatusTerminated(_) => break,
        _ => {}
    }
}
```

`stream` comes from `client.beta().sessions().events().stream(&session.id)`. Add arms that answer paused and custom tool calls.